`allowed_hosts` gives a Claude Managed Agents (beta) cloud environment an explicit allowlist of hosts the sandbox can reach under `limited` networking. The recommended practice is to use it, grant only the minimum network access the agent requires, and audit the allowed hosts regularly. This Python example allows `api.example.com` and also enables MCP server and package manager access.

```python
environment = client.beta.environments.create(
    name="api-access",
    config={
        "type": "cloud",
        "networking": {
            "type": "limited",
            "allowed_hosts": ["api.example.com"],
            "allow_mcp_servers": True,
            "allow_package_managers": True,
        },
    },
)
```